Two requests declined by Claude may be classified differently, and the classification comes with guidance on what to do next. Each possible value has a defined coverage, a stated set of models that return it, and a described way of handling it. An application can check those three points for the models it calls through the Claude API. The classification is the refusal category, which takes one of several values defined in the Claude Platform reference.